**A returning shopper wants the same lamp as last time. Can the Claude for commerce shopping agent put it in the cart if it already "knows" the product ID?**

Only if a tool returned that ID during the current session. Cart writes in the open-source Claude for commerce shopping agent accept product IDs from two origins: a catalog tool or an order tool, called in that session. An ID from anywhere else is not accepted. For your lamp, the ID becomes usable once an order lookup or a catalog search returns it. A matching rule governs what the agent says: products, prices, availability, and store terms come only from tool results in the conversation.